Marisol runs finance operations at a mid-sized logistics firm. Every month she pastes the same long explanation into a new chat with Claude: which sections the monthly report needs, how the company labels its regions, and how duplicate rows get handled before any totals are calculated. The repetition wears on her.

Claude Skills fit this problem. A skill teaches Claude a specific workflow, tool, or process, and it works as a playbook that Claude can reference whenever she needs that particular type of help. Producing reports in a company's format, cleaning and using data the way a person normally does, and pulling and analyzing CRM data are all typical uses. Marisol can open a new chat, say she wants to create a skill for her monthly report, and explain her approach. Claude turns that explanation into a properly formatted skill that can work in future chats.